**Which comes up first in the replacement project, proxy or tunnel client, and what gates each one? Context: Claude Enterprise MCP tunnel, no-gap Docker Compose change.**

The proxy comes up first, alone. Here `NEW` holds the second Compose project's name, set earlier in the same shell.

```bash
docker compose -p "$NEW" up -d mcp-proxy && sleep 5 && docker compose -p "$NEW" logs mcp-proxy
```

Go on only if that log shows `mcp-proxy listening`. The second stage starts the tunnel client:

```bash
docker compose -p "${NEW:?}" up -d && sleep 5 && docker compose -p "$NEW" logs tunnel-client
```

This log must show `relay authenticated` and contain no `at capacity` line. If either check fails, run `docker compose -p "${NEW:?}" down` before retrying, and undo or correct the edit immediately.